**How an attendee planned a day at Code w/ Claude 2026 Tokyo**

The Tokyo edition of Code w/ Claude 2026 combined several formats, and each called for a different kind of preparation. All agenda times were in Japan Standard Time (JST).

First, attendees chose among staged talks. The agenda listed sessions on a Founder stage and on a Builder stage, often in parallel, along with a workshop, "Tool, skill, or subagent? Decomposing an agent that outgrew its prompt," led by Karan Sampath of Anthropic. At 10:45, for instance, the Builder stage offered Siyuan Yan (Matt) of Kyushu University presenting "Code for loved ones: Building customized software to bypass language barriers with my girlfriend," which ran until 11:15.

Second, they checked the language of each session. English was the main language, and the talks given in Japanese were labeled on the agenda. Because live simultaneous interpretation was offered both ways throughout the event, the label did not have to decide the choice.

Third, anyone who wanted office hours had to sign up ahead of time. Office hours were available all day and were conducted in English.

Fourth, demos needed no booking. They also ran all day, and attendees could drop by one in the gaps between sessions.

The day opened with check-in and breakfast from 08:30 to 09:30 and ended with a closing reception from 15:45 to 18:00.